Running the entire agent service on your own infrastructure changes where session data lives: conversation history, sandbox state and outputs are stored by you. That deployment is called self-hosted Claude Managed Agents, and under Legacy ZDR it is the one exception to the product's Zero Data Retention (ZDR) status. Otherwise Claude Managed Agents, a beta feature, is not currently eligible for ZDR, given that its sessions are stateful resources.